`description` is an optional body parameter of the Claude API's Create Service Account endpoint, `POST /v1/organizations/service_accounts`. It holds free text about the service account (a named non-human workload identity) and accepts a string or null. The maximum length is 2000 characters. A request body that sets it alongside the required `name`:

```json
{
  "name": "ci-deploy-bot",
  "description": "Deploys from the CI pipeline"
}
```